**`OnAuthenticationFailed` in a C# MCP server**

`OnAuthenticationFailed` is a `JwtBearerEvents` handler that can change how a C# Model Context Protocol (MCP) server responds when it has never managed to download the authorization server's signing keys. ASP.NET Core answers `401` in that situation if no handler intervenes. The handler below calls `GetConfigurationAsync`, which throws when the keys were never downloaded, and the client receives a `500`.

```csharp
options.Events = new JwtBearerEvents
{
    OnAuthenticationFailed = context => context.Options.ConfigurationManager!
        .GetConfigurationAsync(context.HttpContext.RequestAborted),
};
```